telegram-publishing-specialist is one of the three components of MakeBox Telegram Bot MCP, a plugin from MakeBox AI that connects Telegram bots to Claude. Its role is to assist with authorized Telegram bot content. Specifically, it reviews drafts and destinations before a publication takes place, and the publication that follows its review is one approved by the owner.